Token counts and their cost are a different kind of data from product analytics such as Claude Code commits or active-user summaries. A platform owner who wants to watch how token consumption and spend move over time should call the Usage and Cost Analytics API. The choice is the same whether the organization is managed in the Claude Console or on Claude Enterprise, since the API covers both types.